A startup selling an AI bookkeeping assistant wants each small-business client to pay Anthropic for its own Claude usage, and the lead engineer is deciding how much of next year's roadmap can depend on that arrangement staying unchanged.

The relevant feature is linked billing, part of Claude Platform OAuth, along with its tools for managing linked customers. Claude Platform OAuth is a Beta Service. It is prerelease software, provided under the startup's agreement with Anthropic, such as the Commercial Terms of Service, and under the Service Specific Terms. Endpoints, parameters and behavior can all change while the beta runs, and the service might not be suitable for production use.

The engineer can build on it with that in mind: keep the linking and status-check calls in one small module, so that a changed endpoint or parameter means one edit.